**What actually ships in an MCP tunnel release, and where does it live?**

A release for Claude Enterprise MCP tunnels has three artifacts in `us-docker.pkg.dev/anthropic-public-registry`:

```text
us-docker.pkg.dev/anthropic-public-registry/charts/tunnel
us-docker.pkg.dev/anthropic-public-registry/images/tunnel-gateway
us-docker.pkg.dev/anthropic-public-registry/images/tunnel-client
```

The first is the Helm chart, `tunnel-gateway` is the proxy image, and `tunnel-client` is the client image. Anthropic's release workflow signs all three.

Those signatures protect you only when you check them yourself. Docker, Helm and Argo CD do not look at them when they pull or deploy an artifact. As the operator, verify the three artifacts with cosign 3 or later before every install and every upgrade, and deploy only when all of them pass.